`networking`, inside the `auth` object of a Claude Managed Agents `environment_variable` vault credential, decides which outbound hosts the stored secret can be substituted for. The `limited` form carries an `allowed_hosts` list:

```json
{ "type": "limited", "allowed_hosts": ["api.notion.com"] }
```

The other form is meant for cases where the domains can't be enumerated in advance:

```json
{ "type": "unrestricted" }
```

Limiting is strongly recommended, because it prevents the key from ever being sent to unauthorized hosts.